**Briefing for an MCP server's owner: your share of the work**

Suppose another team tells you that agents from a self-hosted Claude Managed Agents deployment will start calling your MCP server. The deployment signs workload authorization grants and trades them at an OAuth authorization server for access tokens. The authorization server validates the grants. Your server receives the resulting access tokens, and it needs setup of its own.

*Publish your metadata.* Serve RFC 9728 metadata at the well-known address. If your `401` names a `resource_metadata` address, serve it there too. No redirect is allowed at either location. Put the URL that agents call in `resource`. Get the authorization server's exact issuer URL from its administrator and add it to `authorization_servers`.

*Know what token to expect.* The authorization server issues short-lived bearer tokens and no refresh tokens. Each token has an audience that only the MCP server in the request's `resource` parameter accepts, so a token meant for a different server has no standing at yours.

*Check first, act second.* For each request, verify the token or introspect it, and look at four things:

1. Issuer
2. Expiry
3. Scope
4. Audience

A request with a missing or invalid token gets `401`, and one with a missing scope gets `403`. Both decisions come before the tool starts. A failure after that point is a tool error, since otherwise the deployment can send the request again and the tool runs a second time.

*Review what your tools return.* Tokens must not appear in tool results or in tool descriptions. A tool that echoes the incoming request in its result, for example, needs the token removed first.